**Q: Our shared request wrapper always sends `managed-agents-2026-04-01`, and we append extra betas as needed. Sessions work, but memory store calls come back 400. Aren't beta headers additive?**

Not these two. In Claude Managed Agents, a memory store request carrying both `managed-agents-2026-04-01` and `agent-memory-2026-07-22` is rejected with a `400`. This holds on the Claude API, Claude Platform on AWS, and Claude Models on Google Cloud (Anthropic managed).

Since your code sets beta headers explicitly, change the wrapper so that memory store calls replace `managed-agents-2026-04-01` with `agent-memory-2026-07-22` and send only that one. Leave session endpoints on `managed-agents-2026-04-01`, including the call that attaches a store to a session. If you also run on Amazon Bedrock, don't make the swap there: its memory store requests use `managed-agents-2026-04-01` alone.